Hookify rules are configured with YAML frontmatter, a block of YAML settings placed in a markdown file. The rules of this Claude plugin support regex (regular expression) pattern matching, and the matching works across four event types: bash commands, file edits, user prompts, and session stops. A rule defined this way can warn about or block an unwanted behavior.